**Can one of my own subagents run a whole background session in Claude Code? And what if I mistype its name?**

Yes. Combine `--agent` with `--bg`, and the subagent you defined becomes the background session's main agent:

```bash
claude --agent code-reviewer --bg "address review comments on PR 1234"
```

A typo is easy to miss, so read the output. If the name matches none of your subagents, the launch fails: Claude Code prints a `no agent named` warning yet still reports the session as backgrounded. The session then exits immediately with an `--agent '<name>' not found` error. Background sessions are managed in agent view (`claude agents`), which is in research preview.